**What has to change when an existing Java batch job adopts a beta?**

*Our Message Batches code works. Product wants a beta feature turned on, and I need to estimate the edits in the Claude Java SDK.*

Expect four edits. Call `client.beta().messages().batches()` in place of `client.messages().batches()`. Import `BatchCreateParams` and `BatchResultsParams` from `com.anthropic.models.beta.messages.batches`, where their names are unchanged. Switch result types to the `Beta`-prefixed classes, such as `BetaMessageBatch` and `BetaMessageBatchIndividualResponse`. Finally, name the beta with `.addBeta(...)` on the outer `BatchCreateParams` builder, not on `Request.Params`.

```java
import com.anthropic.models.beta.messages.batches.BatchCreateParams;

BetaMessageBatch batch = client.beta().messages().batches().create(
    BatchCreateParams.builder()
        .addBeta(betaName)
        .addRequest(request)
        .build());
```

Here `betaName` is the beta's string and `request` is a `BatchCreateParams.Request` built from that same imported class.